Claude's memory and a folder of files that Claude can open can be used together to keep context from one chat to the next. Memory, the notes Claude chooses to take and bring into later chats, suits how the user likes to work. Files, which hold exactly what the user puts in them, suit the details of each project. Combining them keeps both duties: reading memory occasionally and updating the files.